**A 200 response, but the service account is still a member**

When a request to remove a service account from a workspace succeeds with 200 and the account remains a member, one cause is that the target was the default workspace and the membership was the implicit one. The Claude API leaves that implicit membership in place and treats the request as a no-op. This exception applies to `DELETE /v1/organizations/workspaces/{workspace_id}/service_accounts/{service_account_id}`, the Delete Service Account Workspace Member endpoint.